Before approving anything, a finance systems engineer asks to see the shape of the request that would set up daily bundling of gas costs. The request creates a TRES Finance rollup rule, which consolidates repetitive sub-transactions into one entry per interval. The tres-rollup-rules skill in the TRES Finance plugin for Claude Code names three required top-level fields: `name`, `interval` and `rule`. The optional ones are `startDate`, `endDate` and `ruleId`, which is used to edit a pending rule. The skill also sets `createdBy` to `AI`, so that the audit trail attributes the rule to AI.

```json
{
  "name": "ETH outflow gas — wallet-1 (daily)",
  "interval": "DAY",
  "createdBy": "AI",
  "rule": {
    "internalAccountId": 123,
    "assetId": "ethereum_native",
    "platform": "ETHEREUM",
    "balanceFactor": "OUTFLOW",
    "fees": "ONLY",
    "methodIds": ["0x573ade81"]
  }
}
```

This request omits both dates, which makes the rule open-ended. It also has no `ruleId`, so it creates a new rule.